**Q: I got an `API Error:` in Claude Code saying my request was denied and to contact my admins. I have a fallback model configured, so why didn't it switch?**

Your organization's policy check denied the request. Administrators set up that check with Inference hooks, a Claude Enterprise feature. The denial appears as an `API Error:` line carrying the denial message, which ends with the instructions your administrators configured or, by default, tells you to contact them.

Claude Code doesn't re-send a denied request to the same model or to a fallback model, because the denial is about the request's content and not the model. Before v2.1.239, Claude Code could re-send it, without streaming or on a configured fallback model, before showing the denial.